The content mapping reference `slide-templates.md`, part of the pitch-deck skill in Anthropic's anthropics/financial-services repository, requires that metric definitions on a financial summary slide match those in the original documents. It names two pairs to keep straight: Revenue versus Net Revenue, and EBITDA versus Adjusted EBITDA. Growth rates should be calculated consistently, and the reference's verification step asks whether each calculated rate matches the original documents or a manual calculation.